# Timeline: early symptoms in a Claude Office add-in rollout

The debug command of Anthropic's claude-for-msft-365-install plugin covers several symptoms that an admin may meet when first deploying the Claude Office add-in. Here they are arranged by stage.

**Upload to hour 24.** The add-in may be invisible to users, and that is normal. Microsoft's SLA gives first-time deployments 24 hours to become visible.

**When a user still has nothing in the ribbon.** The thing to verify is assignment. The path is M365 Admin Center → Integrated apps → the add-in → Users tab, where the user or their group should be listed. Nested groups aren't supported.

**First run.** Silent SSO, the sign-in path with no popup, may fail and be followed by an interactive popup that works. The debug command describes this as expected on first run, before a service principal exists in the tenant.

**Sign-in before admin consent.** A popup that closes immediately or loops means the tenant hasn't granted admin consent to the Claude app. The add-in's error paste carries `user_canceled` in its raw error. That value doesn't prove that the user cancelled anything, since the broker maps any close that it can't classify to `user_canceled`.

**Granting consent.** The admin runs the plugin's consent command to generate a consent URL, and a Global Admin approves it:

```
/claude-for-msft-365-install:consent
```

**After consent.** With admin consent granted, the silent sign-in path succeeds.